The early exits in a hand-written Claude refusal retry loop are two `break` statements, shown here with the Anthropic Python SDK:

```python
if response.stop_reason != "refusal":
    break
details = response.stop_details
if details and details.category == "reasoning_extraction":
    break
```

The first fires when the model did not refuse, so no further model is needed. The second fires on a refusal in the `reasoning_extraction` category, which needs a different prompt, so the loop does not pass the unchanged request on to the remaining models.